The `mcp-tunnel` secret in the `mcp-tunnel` namespace holds the server certificate, as `tls.crt`, for a Helm install of the Claude Enterprise MCP tunnel stack. This command extracts it, decodes the base64, and prints the expiry date with `openssl`:

```bash
kubectl -n mcp-tunnel get secret mcp-tunnel -o jsonpath='{.data.tls\.crt}' | base64 -d |
  openssl x509 -noout -enddate
```

Substitute your own install name for `mcp-tunnel` if it differs.